**Q: Quick one: do older models like Claude Opus 4.6 watermark their text, and can my sampling settings interfere?**

Yes to both. The November 16, 2026 release notes reported that text from Claude Opus 4.6, Claude Opus 4.5, Claude Sonnet 4.5, and Claude Haiku 4.5 carried Anthropic's text watermark, which marks AI-generated text. This held on supported platforms, listed in the Help Center article [How Claude marks AI-generated content](https://support.claude.com/en/articles/16266773-how-claude-marks-ai-generated-content).

Sampling settings are the exception. If a request to any of those four models sets `temperature`, `top_p`, or `top_k` to a non-default value, the resulting text might not carry the watermark. A single one of the three parameters is enough, so a Claude Opus 4.6 request that changes only `temperature` might produce unmarked text.